# Worked example: playing a PCM file through a Zoom virtual microphone on Linux

Suppose a Linux app built on the Zoom Video SDK must send a prepared audio file into a session. The Zoom plugin's guide, in Anthropic's knowledge-work-plugins repository, handles this with a virtual mic: a class that implements `IZoomVideoSDKVirtualAudioMic`. Four callbacks are involved. `onMicInitialize` stores the `IZoomVideoSDKAudioSender*` that it is given, `onMicStartSend` transmits, `onMicStopSend` is empty in the example, and `onMicUninitialized` sets the sender to `nullptr`.

```cpp
class VirtualMic : public IZoomVideoSDKVirtualAudioMic {
    IZoomVideoSDKAudioSender* sender_;
    
    void onMicInitialize(IZoomVideoSDKAudioSender* sender) override {
        sender_ = sender;
    }
    
    void onMicStartSend() override {
        // Load PCM audio file
        char* audioBuffer = LoadPCMAudio("audio.pcm");
        int length = GetAudioLength();
        int sampleRate = 32000;
        
        // Send in chunks
        int chunkSize = sampleRate * 2 / 100;  // 10ms chunks (16-bit = 2 bytes)
        for (int offset = 0; offset < length; offset += chunkSize) {
            sender_->Send(audioBuffer + offset, chunkSize, sampleRate);
            std::this_thread::sleep_for(std::chrono::milliseconds(10));
        }
    }
    
    void onMicStopSend() override {}
    void onMicUninitialized() override { sender_ = nullptr; }
};
```

The audio is PCM (raw samples) at 16 bits and 32000 Hz. Each 16-bit sample takes 2 bytes, so one second is 32000 × 2 = 64000 bytes. Dividing by 100 gives a 10 ms chunk of 640 bytes. The loop sends one chunk, sleeps 10 milliseconds, and advances the offset by the chunk size.

Received audio uses the same kinds of units. An incoming `AudioRawData` object returns its PCM 16-bit samples from `GetBuffer()`, its length in bytes from `GetBufferLen()`, its rate in Hz from `GetSampleRate()`, and its channel count from `GetChannelNum()`, where 1 means mono and 2 means stereo.